**Questions and answers on reviewing a stage in a Clinical Trial Forecast report**

The clinical-trial-forecast skill in Anthropic's anthropics/life-sciences repository produces a report whose narrative follows the stages of a simulation model. These answers come from the rules in its report style guide.

**What should a stage subsection say first?**
It leads with the finding that most changes the decision, then presents evidence, then caveats. The opening sentence is in plain language and explains what is established and why that matters before a number appears.

**How many grounding bullets does a stage have?**
It has exactly four, labelled Anchored on, Model choice, Why not and Swing, with one bullet per label.

**Three trials anchor the stage. Can there be three "Anchored on" bullets?**
No. A run of bullets under the same label is not allowed, and multiple sources go into the stage's table.

**When is a paragraph too heavy?**
The norm is a single point made in 2–4 sentences. More than five sentences or more than three numbers means the paragraph is split or its numbers are tabulated.

**May a number appear without introduction?**
It may not. Readers must know the trial behind each number and the reason it is brought up.

**How are sources cited?**
Six short bracket forms are used: [NCT…], [PMID …], [DOI …], [URL …], [guidance: …] and [registry: …]. They become numbered footnotes when the renderer processes the report, and an appendix holds the full details.

**What gets deleted?**
A paragraph goes if the report would lose no decision-relevant fact without it.

**How full is the bottom line?**
It has about 20% more detail than a bare bullet. That covers the recommendation or risk, the key numbers and conditions behind it, and the confidence, so it reads on its own.